**Some Claude Tag screens say "connection" and others say "connector." Typo?**

No, the two words name different things. **Connection** is the term that Claude Tag's federated access pages and their console screens use. It refers to a gateway, a cloud role, or an authorization server that Claude reaches with a token instead of a stored key.

**Connector** refers to a service that Claude Tag reaches with a credential of its own, such as an API key. An Owner or a Claude Tag admin adds connectors on the **Claude's connectors** tab under **Claude's access**. When you see "connection" on a federated access screen, read it as token-based access with no stored key.